**Q: I assumed that going to pages and juggling tabs in Claude's browser tooling was one bundled "tabs" setting. Is that how I'd adjust it?**

It isn't a single setting. In the Claude API beta Messages endpoint (POST `/v1/messages`), the browser toolset `browser_toolset_20260801` treats navigation and tab handling as separate members, and each has its own key in the toolset's optional `configs` object. Those keys include `navigate`, `new_tab`, `list_tabs`, `switch_tab` and `close_tab`.

Because `configs` holds sparse per-member overrides, you can override `close_tab` (with a `BetaBrowserCloseTabConfig`) while omitting the other four, which then keep their defaults. The toolset itself remains one `tools[]` entry with no `name`, and any member you disable via `configs` is dropped from the schema the model receives.